Including the browser use tool in a Messages API request does not cause a HIPAA-related block. The tool, declared with the `browser_toolset_20260801` entry, lets Claude navigate and act on webpages in a browser that your application runs. Its HIPAA status on Claude Platform is nonetheless Not eligible, and HIPAA readiness does not cover it. Because such requests go through unblocked, a normal response from Claude says nothing about HIPAA coverage.